**Anthropic skills and custom skills side by side**

Pre-built Anthropic skills and custom skills are the two skill types that a Claude Managed Agents (beta) agent can reference. The pre-built ones handle common document tasks (PowerPoint, Excel, Word, PDF) and are referenced by name. Custom skills are created in your organization via the Skills API and are referenced by `skill_id` plus an optional `version`. This `skills` argument for `client.beta.agents.create` in the Python SDK shows both:

```python
skills=[
    {"type": "anthropic", "skill_id": "xlsx"},
    {"type": "custom", "skill_id": "skill_abc123", "version": "latest"},
]
```